Suppose a team wants a report waiting in Slack every Monday morning, posted before the first person opens the app. That is standing work, and Claude Tag handles it as a routine that runs on its own. Claude Tag is the Team and Enterprise plan product that puts Claude in a team's Slack channels with its own accounts in the team's tools.